**How to Get a Risk Register from Anthropic's Operations Plugin**

The Operations plugin from the anthropics/knowledge-work-plugins repository includes a skill named risk-assessment, which produces a risk register: a list of risks, each documented in the same format.

**Step 1. Install the plugin.**

```bash
claude plugin marketplace add anthropics/knowledge-work-plugins
claude plugin install operations@knowledge-work-plugins
```

**Step 2. Ask about risk.** The skill's description lists four trigger phrases: "what are the risks", "risk assessment", "risk register" and "what could go wrong". It also applies when you are evaluating the risks associated with a project, vendor, process, or decision.

**Step 3. Check each entry against the format.** The skill calls for seven fields per risk:

1. **Description** states what could happen.
2. **Likelihood** is High, Medium or Low.
3. **Impact** is also High, Medium or Low.
4. **Risk Level** is Critical, High, Medium or Low.
5. **Mitigation** records what is being done to reduce likelihood or impact.
6. **Owner** names who is responsible for managing the risk.
7. **Status** shows where the risk stands.

**Step 4. Confirm the status value.** The Status field has four options: Open, Mitigated, Accepted or Closed.

**Step 5. Review the register as a whole.** The skill instructs Claude to deliver a prioritized register whose mitigations are specific and actionable. It also directs attention to risks that are controllable and material, so those are the risks the register should concentrate on.